# Evaluating a language model for patent practice: the Solve Intelligence method

Patent drafting has long depended on close reading. Before AI tools existed, an attorney prepared an application by hand, working through disclosure materials, interviewing the inventors to identify what was novel about the technology, and scoping the claims so that they captured it. Overlooking one detail could leave the client with a weaker patent.

Solve Intelligence, which builds AI for patent attorneys on the Claude Platform, decided that reputation was not a sufficient basis for choosing a model for such work. According to Anthropic's case study, it tested candidate models on real patent work for which the answers were already known. The graders were people who had done that work themselves, since registered patent attorneys and professionals make up more than a third of the company's team.

Two of the tasks given to Claude show the character of the tests. One required finding a single claim limitation buried in hundreds of pages of earlier patents. The other required building a response to a 103 rejection, the examiner's objection that an invention is obvious. A model earned its place only by getting the work right, and each new model is still put through the same tests.

Angel Wang, the company's Partnerships Lead, named two qualities that stood out, without specifying a model version. The first was performance: "Claude has consistently performed well across multiple tasks, particularly on long-context, reasoning-heavy requirements." The second was restraint. Wang said the company finds that Claude "tends to be appropriately measured rather than overconfident or making promises it cannot substantiate, which is important when building trust in high-stakes patent work."